**Telling archived threads from the rest**

An operations analyst at a travel company stores agent thread records and wants a report column showing which ones were put away and when. He had been inferring it from the last update time, which says only when the record last changed.

The thread object in the Claude API's beta Managed Agents sessions endpoints has a dedicated field. On a `BetaManagedAgentsSessionThread`, which describes one execution thread within a session, `archived_at` is a string in date-time format that gives the moment the thread was archived. If the thread is not archived, the value is null:

```json
{
  "id": "sthr_011CZkZVWa6oJjw1rgXZpnBt",
  "type": "session_thread",
  "archived_at": null
}
```

His report can test `archived_at` for null and print the timestamp otherwise. The separate fields `created_at` and `updated_at` tell him when the thread was created and when it was last updated.